`list.auto_paging_each` is the method chain for going through existing Message Batches in the Claude Ruby SDK. `list` is called on `client.messages.batches`, and `auto_paging_each` is chained directly onto it. The chain iterates over batches. The results inside one batch are read by a different method, `results_streaming`, which takes a batch ID.

```ruby
client.messages.batches.list.auto_paging_each do |batch|
  puts batch.id
end
```